One tab of a home renovation app hunts for tile suppliers online, while another works out how many boxes a floor needs. The developer shares a single model object between them and looks for a per-chat switch.

With Claude for Foundation Models (a beta Swift package for Apple's Foundation Models framework on the OS 27 betas), no such switch exists. Server tools, meaning web search, web fetch and code execution on Anthropic's infrastructure, are configured on `ClaudeLanguageModel`. `LanguageModelSession` cannot hold them because that type is Apple's. Build one model instance per tool set, both here on Claude Sonnet 5:

```swift
let supplierModel = ClaudeLanguageModel(
  name: .sonnet5, auth: auth, serverTools: [.webSearch(maxUses: 5)]
)
let estimatorModel = ClaudeLanguageModel(
  name: .sonnet5, auth: auth, serverTools: [.codeExecution]
)
```

Each tab then passes its own instance as the `model:` argument of its session.